# Worked example: what ends up in one person's Claude monthly recap

Marta is on the Pro plan with memory turned on, so she can see the monthly recap, Claude's account of how she has been using it. In April she chatted with Claude on her laptop and her phone, ran Claude Code sessions in the cloud, and gave Cowork some cloud tasks. In one chat she asked Claude to summarize her Gmail inbox. She opens the recap in mid-May.

**The period.** It loads on "Past month." Ranges end with the last full month, so she sees April. Had April been empty of activity, "Past month" would have shown May so far. The dropdown at the top also offers the past 3 months, past 6 months, and past year, each ending with April.

**The inputs.** Claude builds the recap from recent chats, Claude Code sessions, and Cowork tasks in the cloud. Chats from both of Marta's devices count. A line on the page tells her what was used, for example: "Based on your Claude chats, cloud Claude Code sessions, and cloud Cowork tasks, not sessions or tasks that run only on your computer."

**The inbox chat.** Gmail is a connected service, as is Google Drive. The raw emails that Claude pulled into the chat are not incorporated into the recap, but the summary that Claude wrote about them is.

**The result.** At the top Marta finds a short headline and paragraph that name her actual work and themes, with no generic praise. Further down, "What you used Claude for" divides her topics proportionally and gives each one a brief description and a percentage.